**Bundled skills and same-named skills of your own**

Bundled skills are the prompt-based skills included with Claude Code, such as `/doctor`. An enterprise, personal, or project skill with the same name replaces the bundled one, unless Claude Code reserves that name. A project skill named `doctor`, for instance, takes over `/doctor`, but the alias `/checkup` still runs the bundled skill. In a local terminal session, `/skills` confirms whether your version loaded: that list omits bundled skills, so look for your skill's name there.